`stop_reason: "refusal"` marks a Messages API response in which the request was declined. Code calling Claude Mythos 5.2 (`claude-mythos-5-2`) should have a branch for this value. Order matters inside the handler: look at `stop_details.category`, which identifies the kind of refusal, ahead of the response content. This check is one of the steps in migrating from Claude Mythos 5 to Claude Mythos 5.2.